A procurement lead at a health system is comparing vendors whose products read patient charts. Before the committee meets, he wants an example of why one vendor chose its underlying language model over the alternatives.

Qualified Health, which built its platform with Claude Sonnet 4.5, selected Claude after a structured evaluation of multiple models. Anthropic's case study lists the grounds: accurately extracting clinical information, minimizing hallucinations and producing outputs fully traceable to source data, capabilities it calls required for safe use in clinical settings. Founder Justin Norden described the need this way: "We need models that can consistently identify the right clinical signals, avoid introducing errors, and make every output fully referenceable to the source data. In our evaluations for this work, Claude demonstrated the strongest performance across those dimensions." That result comes from Qualified Health's own evaluations and applies to this work.